Amira, Amira Learning's AI reading tutor, makes coaching decisions in the moment while working with a student. According to Anthropic's case study, it does this with Claude's assistance and provides hundreds of science-based interventions that support reading growth. The case study also says that Amira implements voice-based AI dialogues and comprehension conversations, and that these are for elementary students.